Between client calls, a busy advisor answers messages with one word and dislikes being asked the same thing twice. The portfolio-rebalance-review skill in Anthropic's Claude for Financial Advisors plugin suits that habit when it needs to save a portfolio to the analytics platform. Claude is told to ask once per conversation, not once per save, and as late as possible before the save: after the saved-portfolio listing and the security search have returned. The request goes in the same message as any question still open, such as a proxy or exclusion for an unresolved position, and it comes last so that a bare "yes" plainly answers it. Claude then ends its turn. Once the advisor agrees, later saves in that conversation go ahead without asking, including the proposed book that Step 4b saves, and the close of Step 6 still names each one.